**A partial plan arrives labeled as partial**

When advice from an advisor model is cut short, the executor model does not have to guess whether the plan is complete. The Claude Messages API adds a line to the end of the advice text, and that line reaches the executor's context. With an advisor that returns plaintext `advisor_result` content, the application can read the line as well. This happens only if the beta advisor tool's definition (`advisor_20260301`) includes `max_tokens`. For a cap of 2048, the appended text is `[Advisor output truncated at max_tokens=2048.]`.